**`claude mcp remove` and OAuth tokens**

`claude mcp remove <name>` removes an MCP (Model Context Protocol) server from Claude Code. For a remote server, it also deletes the OAuth tokens and client registration that Claude Code stored. It does not revoke those tokens at the authorization server that issued them. Revocation is the job of `claude mcp logout <name>`, which works where the authorization server supports revocation. Run it in your shell first:

```bash
claude mcp logout notion
claude mcp remove notion
```